An agent whose work happens within webpages can use a tool intended for that setting. On Claude Opus 4.8, the supported option is the browser use tool, and its identifier is `browser_toolset_20260801`. The name resembles `computer_toolset_20260801`, the computer use toolset that Claude Opus 4.8 also supports, and the two share a date suffix, so the `browser_` prefix is what marks the webpage tool.